**A member's morning in Claude Enterprise, annotated for CMEK**

Lena works at a company whose Claude Enterprise organization uses a customer-managed encryption key (CMEK). The notes show which key protects what she touches.

**8:40.** She chats with Claude in the mobile app, then continues on the web. *The unified Claude experience brings chat and Cowork together, and its chats are encrypted with the company's key on the web, in Claude Desktop, and in the mobile apps.*

**9:05.** She schedules a weekly summary. *The task's name, instructions, and run content use the company's key. OpenTelemetry export from cloud Cowork sessions is off, and that includes cloud runs of this task and any part of a chat that runs in the cloud.*

**9:30.** She edits **Instructions for Claude** in Personal preferences. *That section and Cowork **Global instructions** are set at the account level and shared across all of her organizations. Anthropic's key encrypts them, as it does her name, email address, profile picture, and device names.*

**10:15.** A connector offers a skill, and she selects **Always allow** so that Claude can load it. *The option exists because an owner turned on skills from connectors. Anthropic saves her choice, the connector's ID, and the skill's name and version under Anthropic's key.*

**11:00.** She looks up a project by name. *Search boxes like this one send the typed terms in the request URL, so the terms might be logged outside the company's key. Separately, Anthropic can preserve specific records in three narrow cases, and the company's key doesn't cover those records.*